A Claude Enterprise user who can't find a way to invite an outsider to an artifact by email (beta) may be meeting the default, because Enterprise plans start with this ability off while Team plans start with it on. An Owner or Primary Owner is the person to ask. Enterprise Owners who want to allow only colleagues in the company's other organizations can enable "Email invitations within your parent organization." The broader switch, in Organization settings > Artifacts, is "Email invitations outside your organization."